**Choosing where CLI-created cloud sessions run**

When you start a cloud session from the Claude Code CLI, for example by running `claude --cloud`, the session needs a cloud environment. With nothing configured, Claude Code chooses one from your list of environments. To make a particular environment the default, you store its ID as a string, either an Anthropic-hosted `env_...` ID or a self-hosted `ccpool_...` ID. The setting that holds this ID is `remote.defaultEnvironmentId`.